Returning every screenshot at the same dimensions matters when your application runs a browser for Claude. The images themselves are what Claude works from to determine the viewport size, on `claude-sonnet-5-5` and the other models that support browser use. The viewport is the rendered page area in which click coordinates are measured. Its width and height are not declared up front, because the Claude API's browser use toolset, `browser_toolset_20260801`, carries no display dimensions.